`user_profile_deleted` is the `type` value in the Claude API's response to a successful `DELETE /v1/user_profiles/{id}`, the request that removes an end customer's user profile. That response also repeats the deleted profile's ID. When the request fails with a server error, send it again; getting a `404` on the second attempt tells you the first one succeeded. The Python SDK exposes the repeated ID as `deleted.id`:

```python
client = anthropic.Anthropic()

deleted = client.user_profiles.delete(profile_id)

print(deleted.id)
```